Session age is a risk for extended MCP calls on first-party Claude Managed Agents (beta). A developer who reuses a session several days old for a long MCP Task (a long-running MCP call, which needs async tools) might see it go idle with an error partway through, with the result lost to the script. Beginning the task in a fresh session is the advised precaution. What interrupts the older session is a requirement to reauthenticate.